A consultant named Tomás builds admin tooling for several clients. For one of them, a publisher, he wrote a script that makes named groups in the client's Claude tenant, and he would like to sell the same script to a small design studio.

Before quoting the work, he has to check which kind of organization the studio has. His script relies on the RBAC Groups API (RBAC means role-based access control), a beta part of the Claude API that includes `POST /v1/organizations/rbac_groups` for creating groups. The RBAC Groups API is available to Claude Enterprise organizations only. The publisher is on Claude Enterprise, so the script fits there. If the studio is not a Claude Enterprise organization, the group-creation endpoint and the rest of the RBAC Groups API are unavailable to it, and Tomás should not offer the script.